A new workspace for an organization is made with a POST to `/v1/organizations/workspaces`, and a GET on the same path lists the existing ones. Adding `/{workspace_id}` targets a single workspace, where GET reads it and POST updates it. From Rust, the Anthropic Rust SDK sends these requests through the beta resource `client.beta().organization().workspaces()`, using the methods and awaited return types shown here.

```text
create(WorkspaceCreateParams)      -> BetaWorkspace
retrieve(WorkspaceRetrieveParams)  -> BetaWorkspace
update(WorkspaceUpdateParams)      -> BetaWorkspace
list(WorkspaceListParams)          -> Page<BetaWorkspace>
```